When someone asks Claude for a reading list, or wants studies, evidence, papers or prior work on a subject, a skill in the Claude marketplace's OpenAlex plugin is meant for the request. It searches OpenAlex, an index of scholarly research, and the results come back accompanied by the exact query that produced them. That skill is named literature-search.